**What operational gains did Cox see in marketing and sales with Claude, and did it cut capacity afterward?**

Cox Communications reported in Anthropic's June 29, 2026 case study that its Claude-based marketing suite delivered 55% faster speed to market and 40% higher efficiency. It also saw a 2-point lift in conversion, which the company described as an early indication. Cox did not cut the freed capacity; it redeployed it against new growth.

On the sales side, the gain came from SAMI, the sales agent that assembles account history, product usage, and a recommended script for a seller. SAMI reduced the preparation a seller does for a call from hours to minutes.